**A name alone cannot introduce an unknown tool**

Naming a tool mid-conversation works only when the request already holds its definition in `tools[]`. To keep such a tool out of the model's context until it is wanted, a Python application declares it like this:

```python
{"name": "search_database", "description": "Search the database",
 "input_schema": {"type": "object", "properties": {"query": {"type": "string"}}},
 "defer_loading": True}
```

The deferred tool is known to the request and gets loaded once a system message names it. That message holds a `tool_addition` with a `tool_reference`, the by-reference form of mid-conversation tool changes. The feature is a Claude API beta needing `inline-tools-2026-09-15` or `mid-conversation-tool-changes-2026-07-01`, and Claude Sonnet 5 lacks it.